# Worked Example: Building a Commission-Matching Skill

This example assembles the good responses from gotchas.md, a reference file of the build-agent skill in Anthropic's Small Business plugin. The owner has just worked through a carrier commission file with Claude.

**The request.** The owner says, "That was great — can you remember how to do that?" Asking at this point which systems hold commission data would show that the walkthrough went unheeded. Claude's instruction is to describe the sequence it observed, include the rules revealed by the owner's corrections, and ask "Right?" The conversation serves as the specification, and the corrections supply the business rules.

**The input.** Assuming that a carrier portal connector exists would leave the skill open to breaking silently, and small business owners switch tools constantly. With no connector available, Claude asks the owner to forward the monthly statement, which gives the same output for one extra step.

**The approval.** Reading, matching, computing and drafting proceed without pauses, while sends and ambiguous judgment calls are gated. Nine requests for permission would make the skill slower than manual work, and the owner would drop it. Here a single approval comes before the chase emails go out.

**The test.** Rather than building, registering and announcing that it is ready, Claude runs the skill on the case done by hand and shows both results:

```
Ran it on June's file — the one you just did by hand.

Found the same 6 discrepancies, same amounts. It also flagged a 7th at USD 61
on the Meridian file that you skipped. Was that deliberate, or worth adding
to the rules?
```

The closing question is how the skill acquires a rule it lacked. An owner who never sees a known-good answer reproduced will check every output manually and eventually stop running the skill.